**The 24-hour clock for serious adverse events**

Twenty-four hours is the limit for a site to tell the sponsor about a serious adverse event (SAE), counted from the moment the site learns that SAE criteria are met. A phone call or email to the sponsor's safety contact is the method, and incomplete information allows a preliminary first report. Next comes the full SAE report form, due within 24-48 hours, then follow-up reports as facts emerge, and a final one at resolution or stabilization. Anthropic's clinical trial protocol skill prescribes this sequence in Section 8.3.6, Serious Adverse Event Reporting.